HTTP status `529`, returned for requests that write data, can signal a full Docker disk when self-hosted Claude Managed Agents runs on Docker Compose. Session volumes take space on the same disk that holds the database. Look at disk usage without delay, for example on Linux:

```bash
df -h
```

If the output shows free space, the server might simply be under load, and the right response is to send the request again.